**Processing order of the system prompt on Amazon Bedrock**

The system prompt is processed before any user messages in a conversation with Claude on Amazon Bedrock. It is the role text passed through the top-level `system` parameter of the `converse` call. Because it comes first, Claude knows what role to adopt before it sees user input. If the prompt describes an AWS cloud support specialist, that role is already in place when the first entry in `messages` is read.